**Q: We saw an odd login on a Claude Enterprise Owner's account. Clusters and hosts look clean. We checked every MCP tunnel and recognized all certificates and tokens. What do we archive?**

**A:** Nothing. When an Owner's account is the only thing that could be compromised, the response begins with a check of each tunnel, and a tunnel is archived only if it has an unknown certificate or token. Since none of yours does, the Owner stops at this point and tells the engineer who runs the tunnel stack. Had one tunnel shown an unknown certificate or token, you would archive that tunnel alone and do the later steps only for it. Keep in mind that archiving is permanent and means adding connectors again with new URLs.